A general counsel is tired of a recurring argument: the brand team writes bold headlines, and her lawyers send them back flattened. She wonders whether an automated review would only strip out more of the life. The marketing-claims-review skill in the `product-legal` plugin of Anthropic's claude-for-legal repository states a purpose that addresses both sides. It describes the tension this way: "Marketing wants to say the product is the best. Legal needs it to be true, or at least not provably false."

The skill therefore sets out to do two things. It looks for the claims that would draw a demand letter from a competitor or an inquiry from a regulator. It also suggests how to keep the energy of the copy while fixing the exposure. Her lawyers review the resulting draft and make the decision.